An organization on Claude Platform (Claude Console) has no way to call `GET /v1/organizations/plugins/{plugin_id}/versions/{version}/content` to download a plugin archive, and the same holds for any organization with HIPAA readiness switched on. Access requires a Claude Enterprise organization without that setting. The restriction is not particular to the download call; it is the availability rule for Anthropic's whole Plugins API.